Refunds, cancellations, and downgrades to an ineligible plan (Free, Pro, and Enterprise are ineligible) end the flow of monthly Claude API credits from a Claude Max, Ultra, or Team plan. New credits stop at the time the plan ends. Credits that the linked Claude Console organization already holds are kept, and they remain usable until their expiry.